The `citations` array on a `text` block is restricted in `user` messages under Claude API version `2026-10-21`. If the array is non-empty, the Messages API returns a 400 error. This covers two placements: a `text` block that sits directly in the `user` message, and a `text` block nested inside a `search_result` block within that message.